**Q: My MCP tool just needs a quick "are you sure?" before it runs. Since `build-mcp-app` has a confirm dialog widget, that's the recommended way, correct?**

Not for a simple yes or no. The widget-templates reference of the `build-mcp-app` skill, in the `mcp-server-dev` plugin at anthropics/claude-plugins-official, says to prefer elicitation over a widget for simple confirmation. Elicitation uses a native form rather than custom widget HTML, and the reference points to `../build-mcp-server/references/elicitation.md` for details. The confirm dialog widget, an HTML template with Cancel and Confirm buttons, is reserved for cases where you need custom styling or context beyond what a native form offers.